Path C1 of the `rfq-to-quote` skill in Claude for Manufacturing imports a customer's STEP file as bodies into a new document. The path is unverified and has never been run through the connector, and the file has to be on the machine running Fusion. Nothing is generated on it: there is no sketch, no extrude and no change to the imported bodies. It only reads the bounding box, the volume, and the planar and cylindrical faces with their sizes.